**Script or ADMX: two Windows templates for Claude Code managed settings**

Windows administrators find two Windows-specific options among the example templates in `examples/mdm` of the anthropics/claude-code repository. They differ in the tool that delivers them and in where the Claude Code settings end up.

| | PowerShell script | ADMX template pair |
| :--- | :--- | :--- |
| Files | `windows/Set-ClaudeCodePolicy.ps1` | `windows/ClaudeCode.admx` with `en-US/ClaudeCode.adml` |
| Delivery | Intune **Platform scripts** | Group Policy, or Intune **Import ADMX** |
| Destination | `C:\Program Files\ClaudeCode\` | `HKLM\SOFTWARE\Policies\ClaudeCode\Settings` |
| Form written | A `managed-settings.json` file | A REG_SZ registry value holding single-line JSON |

The script puts a file on disk, whereas the ADMX pair writes to the registry. Intune can deliver either one, through a different feature in each case. For Group Policy, the directory's README lists the `.admx` and `.adml` files, which are used together.

A third template is also usable on Windows without being tied to it. The directory's `managed-settings.json` works on any platform and is deployed to the system config directory. It has the same file name as the file that `Set-ClaudeCodePolicy.ps1` writes.

Whichever template is chosen, settings deployed this way rank highest in Claude Code's settings precedence order, the ranking that determines which setting applies. Users cannot override them.